Personal connectors in Claude Tag were rolling out on Team plans as of Anthropic's announcement on September 24, 2026, with Enterprise plans to follow. The feature lets Claude use tools connected to a person's own Claude account for requests which that person makes in a Slack channel. Claude Tag itself was in beta at the time of the announcement.